**I'm an admin with an organization on the Claude API, and part of the company uses Amazon Bedrock. Same sign-in for the Verification Portal?**

The starting points differ. The Verification Portal is where an admin accepts the Platform Zero Data Retention terms, under **Programs**, and the way in depends on where the organization that creates your user profiles is.

For an organization on the Claude API, sign in at https://portal.anthropic.com/programs/platform-terms and select the organization. If you use Amazon Bedrock, start in AWS instead.

Before accepting, read how to separate eligible traffic from other traffic: accepting too early can give zero data retention to customers of yours who aren't eligible. If you offer it from several organizations, separate the traffic in all of them first.